The Code with Claude Code of Conduct for the 2026 conference names several ways of treating other people as unacceptable. They include offensive verbal or written comments about the personal characteristics it lists, such as age, race or religion; lewd, sexually explicit or obscene language, gestures or imagery in public spaces; deliberate intimidation, stalking or following; and harassing photography or recording of an attendee without consent. Sustained disruption of sessions, workshops or other activities is also listed, as are unwelcome physical contact or sexual attention and clothing or behavior that is provocative, offensive or unsuitable for a professional environment.